**The `baseline` grader in Claude Code plugin evals**

`baseline` is a grader type (a pass/fail check) available in `claude plugin eval`, which requires Claude Code v2.1.269 or later. It takes two options: `baseline_file` and `criteria`. `baseline_file` names a reference transcript, a `.jsonl` file kept in the case directory. A judge compares the run with that transcript, and the grader passes when the judge finds that the run satisfies the criteria at least as well as the reference does.

```yaml
graders:
  - name: matches-reference
    type: baseline
    baseline_file: reference.jsonl
    criteria: The reply covers every requested change.
```